**`enforceAnthropicSignIn`**

`enforceAnthropicSignIn` is a Claude Code setting that requires either a claude.ai login on Anthropic's API or an Enterprise Admin Console sign-in. It belongs to the authentication and providers group. The key has `Managed` scope, so it can go only in the settings an organization deploys, not in user, project, or local settings files.